**The expected upgrade of `iss` from SHOULD to MUST**

Including `iss`, the RFC 9207 issuer parameter, in authorization responses is a SHOULD for authorization servers in version 2026-07-28 of the Model Context Protocol (MCP) authorization specification. A future revision is expected to raise it to MUST. To ease that transition, implementers are encouraged to emit and validate `iss` now. Client handling of a missing `iss` does not change in the meantime: rejection stays keyed on the metadata field `authorization_response_iss_parameter_supported` until the later revision defines the upgrade path.